Inès is a freelance grant writer with an old laptop and little patience for setting up software. She would like Claude to keep track of her projects from one session to the next, but she assumes that this means running some program on her own machine, and she has put it off for that reason.

Mem0, a plugin on the Claude marketplace that gives an agent persistent memory across sessions, does not ask for that. Its listing states: "Cloud-hosted, no local install." Cloud-hosted means that the service runs remotely, so Inès has nothing to install on her laptop for it. She connects Mem0 to Claude through the "Add to Claude" link at claude.com/marketplace/plugins/mem0. Once Mem0 is connected, Claude can store her preferences, project context and conversation history.